Tomás is preparing a community college economics course and wants to know whether the order of his chapters is the only sensible one. He plans to attach his syllabus and ask Claude to map which topics depend on which. One short addition improves the result: he should say which book he teaches from. When Claude maps a syllabus, it also suggests other common ways to order the topics, and naming the specific textbook makes that guidance on alternative orderings sharper. Tomás can write, "I'm teaching from Mankiw. Map which topics depend on which, and tell me where another order is common." The syllabus is the only required context, so the book title is an optional detail that costs one sentence.